**Q: I need to leave soon. I figure I can quit my Claude Security full-screen scan now and pick it up again tomorrow?**

You can't. A stopped scan cannot be continued, and it usually has no report.

In the `claude-security --tui` view, pressing `q` while the scan runs brings up a confirmation: `y` stops the scan and `n` lets it continue. Take care with `Ctrl+C` as well, since pressing it two times stops the scan. If you want the report, let the scan finish. After it ends, `q` simply closes the view.